A freelance wedding photographer would like help with billing, but she worries that a half-finished bill could reach a client before she has looked at it.

The listing for the "[Retiring] Intuit QuickBooks" connector for Claude speaks to that worry. It says there is "always" a clear preview and the user's confirmation before anything is sent.

With that check in place, the connector can create, update, send, duplicate and schedule invoices and estimates. It can add customers and products, and it can generate and send payment links and reminders. The photographer could add a new couple as a customer, prepare an estimate, review the preview and confirm before it goes out.

The connector is retiring and will stop working in January 2027. Its named replacement is "Intuit QuickBooks".